**`workspace_ids` once a federation rule stops applying everywhere**

`workspace_ids` is the list that determines where a federation rule is enabled after you limit it with the Anthropic Terraform provider. Limiting takes two settings in one apply: `applies_to_all_workspaces` becomes `false`, and the rule's own `workspace_id` is set. From then on, the rule is enabled only in the listed workspaces. Review the list, since it can include more workspaces than the one you set.

```hcl
applies_to_all_workspaces = false
workspace_id              = "wrkspc_00000000000000000000000"
```